The developer of an internal chat bot at an architecture firm wants it to post a readable sentence whenever a colleague signs off on a security setting. The raw record from Claude Platform contains this fragment:

```json
{
  "type": "org_security_control_attestation_updated",
  "control": "directory_sync_enabled",
  "action": "attested"
}
```

This is part of a Security posture activity from the Compliance API Activity Feed, and two fields give the bot its subject and verb. `control` names the security control, meaning one recommended setting or practice; here it is `directory_sync_enabled`. `action` reports what happened to that control's attestation, which is a person's recorded statement about the control. The value `attested` means that the control had no attestation and one has now been recorded. The bot could therefore post: "An attestation was recorded for `directory_sync_enabled`, which had none."